The Support team is the contact for anyone who can't sign in to a Claude account to log out of all sessions. To reach the team, open any Claude Help Center page and click the message icon in the bottom right. The Help Center article "How to get support" (support.claude.com/en/articles/9015913) gives additional information.